Access to Claude Mythos 5.2 is restricted to organizations that Anthropic has verified through one of its verification programs. The Cyber Verification Program is one example. Claude Mythos 5.2 does not differ from Claude Fable 5.2 in capabilities, specifications, or pricing. An organization requests access in one of two ways: it applies to the program that covers its use case, or it contacts its account team.